Catching errors early is the reason Claude is told not to fill out an entire three-statement model in one pass and present it as finished. Instead it is to pause for the user's confirmation five times: once the tabs are mapped (no cells touched yet), once historicals are in (values and periods checked against source data), once the Income Statement is projected (subtotal checks), once the Balance Sheet is built, and once the Cash Flow Statement is built. This sequence is laid out in the 3-statement-model skill from Anthropic's anthropics/financial-services repository.